**Sixty writes a minute, shared across the Plugins API**

Sixty requests per minute is the total that a Claude Enterprise organization has for every Plugins API call that creates, changes, or deletes something. If a job spends 45 of those requests on changes within one minute, 15 remain for anything else in that group during the same minute. One of the Claude API operations drawing on this shared per-organization limit is Delete Plugin, `DELETE /v1/organizations/plugins/{plugin_id}`.